**Q: My Claude Code deploy command has three numbered placeholders, but I sometimes pass two flags at the end. The second flag just gets dropped, right?**

Not in the example that Anthropic's plugin-dev plugin gives. Its command-development skill shows a slash command mixing positional arguments with the remaining ones:

```markdown
Deploy $1 to $2 environment with options: $3
```

When it is invoked as

```
> /deploy api staging --force --skip-tests
```

the skill shows it expanding to

```
Deploy api to staging environment with options: --force --skip-tests
```

Here `$1` is `api` and `$2` is `staging`, while `$3` takes both trailing flags, `--force` and `--skip-tests`, so neither is lost.